**PR review status indicator in the Claude Code prompt footer**

The PR review status indicator is a colored dot with a clickable link in the Claude Code prompt footer. It shows the state of the current branch's pull request (PR): approved, changes requested, pending, or draft. Claude Code 2.1.20 added it on January 27, 2026. Version 2.1.23, on January 29, 2026, changed merged pull requests to show a purple status indicator in the footer.